Tomás, a backend developer, heard from a colleague that "commit-commands" is worth having in Claude Code. He expects to copy files around by hand, and he wonders whether he must register a source again for every add-on he wants.

He doesn't. Claude Code gets plugins from a marketplace, a catalog listing plugins and where to fetch them. A marketplace is added once; after that, each plugin is installed by a name that pairs the plugin with its marketplace:

```
commit-commands@claude-plugins-official
```

Here `commit-commands` is the plugin and `claude-plugins-official` is Anthropic's official marketplace. The path has three steps. The marketplace lists the plugin. Tomás installs that plugin, which is one directory handled as a single unit. Claude Code then loads its components, such as skills, agents, hooks, and MCP servers.